**Keeping a constraint as description text (Python)**

Not every constraint in a JSON schema is supported by the Claude API's structured outputs, the feature that fits Claude's reply to a schema. Instead of discarding those constraints by hand, a Python developer can have them moved into the descriptions of the fields, adjust the outcome where necessary, and only then send it. The helper for this is `transform_schema()` from the `anthropic` package.

```python
from anthropic import transform_schema

prepared = transform_schema(raw_schema)  # raw_schema: your plain JSON schema
output_config = {"format": {"type": "json_schema", "schema": prepared}}
```